**Reading a session trace: two failures, two recoveries**

The trace below comes from an executor, the application code that carries out calls from the Claude API's browser use tool (`browser_toolset_20260801`) in the application's own browser. The model is `claude-opus-5-5`, and each line shows a member tool (one of the toolset's individual actions) with the text returned for it.

```text
turn 4  navigate    ERR  Error: Navigation to https://example.com/status timed out after 30 seconds. The page may be unavailable.
turn 7  left_click  ERR  Error: ref_3 is stale or not found on the current page. Re-read the page to get fresh references.
turn 7  type        ERR  Not executed: an earlier action in this turn failed.
turn 7  key         ERR  Not executed: an earlier action in this turn failed.
```

**The ERR column.** Each of these lines went back as an ordinary error result: `is_error: true`, text describing the problem, `"toolset_name": "browser"` echoed, and no `browser_state` block (the structure that reports open tabs).

**Turn 4.** The message carries the URL, the wait and a likely cause. `claude-opus-5-5` reads this text and adapts its next step to it. Had the executor sent only `Error: navigation failed`, the model would have had nothing to act on.

**Turn 7, first line.** `ref_3` is an element reference, a handle for an element on the page. The error names the handle that no longer resolves and states the remedy, which is to read the page again.

**Turn 7, remaining lines.** Three calls arrived as one batch. Once the click failed, `type` and `key` were skipped, yet each still received its own error result. Dropping those two results would leave member `tool_use` blocks from an earlier turn without a matching `tool_result`, and the next request would come back as `invalid_request_error`.